**My Python script opens a Claude Managed Agents session and immediately posts the task in a second call. Can those be merged?**

Yes. Put the task in the `initial_events` parameter of `client.beta.sessions.create(...)`, next to the required `agent` and `environment_id`:

```python
session = client.beta.sessions.create(
    agent=AGENT_ID,
    environment_id=ENVIRONMENT_ID,
    initial_events=[
        {"type": "user.message", "content": [{"type": "text", "text": "Fix the failing tests."}]},
    ],
)
```

The entry is a `user.message` event whose `content` is a list holding a text block. `AGENT_ID` refers to an agent you created beforehand with `agents.create()`. This collapses creation and the first send into one request, so the separate send call can go. The session comes back already `running`, which matters if later code expects `idle`.